**The skipped MCP server warning on stderr**

`Warning: 1 MCP server skipped due to invalid config:` is an example of the startup warning that Claude Code prints to stderr after skipping invalid `--mcp-config` entries. The reason for each skipped entry follows it. The warning appears when a person runs the `claude -p` command in a terminal. If stderr is redirected, or captured by a program such as a CI runner or an SDK host, no warning is printed, and the skipped entries are reported only in the `mcp_server_errors` field of the `system/init` event.